Armaan Sarkar, CTO of Medallion, described how Claude Tag handles payer-rules questions that it is unsure about. "When it isn't confident, it tags in the right expert, and their response becomes the basis for future answers on related topics," he said in Anthropic's September 14, 2026 article "How healthcare organizations use Claude Tag." Claude Tag is the beta product that brings Claude into Slack, where Medallion's engineers ask it about payer rules.